**Why a custom tool called `read` or `mcp__lookup` is rejected**

You add your own file reader to an agent, call it `read`, and get a 400 error. The same happens with `mcp__lookup` or `ant__lookup`. The first matches a built-in agent tool, and the other two start with prefixes that new tools may not use. Picking something like `storage_read` avoids the conflict. These are the naming rules for new custom tools in Claude Managed Agents (beta): no `mcp__` or `ant__` prefix, and no match with a built-in tool name.